**Q: A teammate says the Claude API caps non-streaming calls at about 21K output tokens. Is that a server limit we have to design around?**

The API has no such rule. The refusal comes from the client library. The Python, TypeScript, Ruby and Rust SDKs refuse a non-streaming request when `max_tokens` is over 21,333, and the Go SDK does the same when `MaxTokens` is over 21,333.

Streaming avoids the check. If your code wants a single finished result and has no use for incremental events, you can stream the request and still get one complete message from the stream. Large requests have a separate, real concern: one with more than about 32,000 tokens of thinking can hit timeouts and connection limits, and batch processing is the route for it.